**I have an Admin API key (`sk-ant-admin01-...`). Do I need to create a different kind of key before I can query compliance activities?**

Not necessarily. The Activity Feed of the Compliance API accepts two key types: Admin API keys, which start with `sk-ant-admin01-...`, and Compliance Access Keys, which start with `sk-ant-api01-...`. What matters is the scope. Whichever key you send must carry `read:compliance_activities`. If your Admin API key has that scope, it can call the feed. A Compliance Access Key qualifies on the same condition. Each key type carries the scope only under certain conditions, which come from how the Compliance API is set up, so confirm the scope on the specific key that you plan to use.